An engineer at a warehouse software company has an assistant with two kinds of jobs. Recalculating delivery routes takes minutes, so it runs in the background. Looking up a shelf location takes an instant, and she wonders whether that lookup needs the same background handling.

It doesn't. On the Claude Messages API, a call that finishes right away is handled directly: the application reads the `tool_use` block in Claude's response, does the work, and replies with a `tool_result` block in a `user` message. The result's `tool_use_id` identifies the call that it answers. In Python, where `tool_use_id` holds that identifier, the block looks like this:

```python
{
    "type": "tool_result",
    "tool_use_id": tool_use_id,
    "content": "Aisle 4, shelf 2",
}
```

Async tools, which answer with a running result first and send the final result later, suit the route calculation on models that support them. One loop can serve both kinds of tool.